**I'm moving from the demo's fake test runner to real CI logs, and I want to add a deploy tool next. Any security gotchas with Claude's async tools?**

Two. First, real output such as a test log can carry text from outside your control, so treat it as untrusted. Anthropic's example loop for the Claude Messages API doesn't face this, because its slow `run_tests` stand-in only sleeps for 10 seconds and returns a fixed summary. Your CI logs are different, and the guidance titled "Treat tool output as untrusted" applies to them.

Second, a deploy is a risky step, as is a payment. For any tool that takes such a step, follow the guidance titled "Handle async tool output safely" before you add it to the loop.